During a database outage, Ingrid saw that developers kept getting answers through the Claude apps gateway although it could not look up anyone's spending. As the on-call engineer she has to explain why, and say whether the gateway can refuse requests instead.

The optional `enforcement` block in `gateway.yaml` controls how spend-limit checks behave when the Postgres store is unavailable. Its field `fail_closed_on_error` defaults to `false`, so enforcement fails open and inference stays up during an outage. Setting it to `true` fails closed:

```yaml
admin:
  admin_groups: [platform-finops]
enforcement:
  fail_closed_on_error: true
```

The cost is availability. Over-cap developers are blocked, but so is everyone else if the store is unreachable. The value `true` also requires an `admin:` block, the section that turns on spend limits, which is why one appears in the example.